**Re-running `./agents/setup.sh` in Sentry × Claude Managed Agents**

`./agents/setup.sh` is the setup script of the Sentry × Claude Managed Agents example in anthropics/claude-quickstarts, and it is also how changes to the agent are applied. After you edit the agent's YAML in `agents/sentry-triage/`, you run the script again:

```sh
./agents/setup.sh
```

Besides applying the edit, the re-run re-pins the deployment to the new version of the agent, so the deployment points at the version that reflects your change.